Priya manages a small marketing team. Each time Claude drafts a campaign brief for her, she copies the text out of the chat, pastes it into another tool and emails it around for comments. The versions drift apart within a day.

Claude artifacts remove the copying step. An artifact is work that Claude builds and keeps open in a panel beside the conversation: a document, slide deck, design, spreadsheet, whiteboard, dashboard or animation. Priya asks Claude for the brief as a document, and it opens next to her chat. The artifact also has its own page and link, so she can share it and collaborate with her team directly in Claude.

Every plan, including Free, can ask for an artifact and make Claude Docs, Slides and Design. Other kinds depend on the plan.